The head of security at an electricity distributor is weighing whether early access to new AI models is worth his team's time. He wants to hear what a peer gained beyond a list of fixed bugs.

Noopur Davis, EVP, Chief Information Security and Product Privacy Officer at Comcast, named two gains in Anthropic's article of October 6, 2026. Comcast took part in Project Glasswing, Anthropic's limited access program for defenders of critical infrastructure, and used Claude Mythos Preview.

The first gain was time. "Early access probably accelerated our understanding of the security capabilities of frontier AI models by about a year," Davis said. That figure is Davis's own estimate, hedged with "probably."

The second was contact with other participants. Davis said Comcast appreciates the community Anthropic has built around the program, because it allows participants to share lessons learned and so helps the wider ecosystem.